A reviewer has left questions on a GitLab merge request that Chloe, a full-stack developer, created with Claude Code. She wants the conversation behind it and has been scrolling through dozens of saved sessions, guessing by label.

Search mode in the Claude Code session picker gets her there directly. She opens the picker with `claude --resume`, or `/resume` inside a session. Typing `/`, or any printable character other than `Space`, `j` or `k`, enters search mode and filters the sessions. Those three keys are excluded because `Space` previews and `j` and `k` navigate, so a search that begins with one of them should start with `/`.

Chloe pastes the merge request URL, and the picker finds the session that created it. Pull or merge request URLs from GitHub, GitHub Enterprise, GitLab and Bitbucket all work. `Esc` leaves search mode.